cwc-makers, Anthropic's onboarding plugin for the Code-with-Claude Makers Cardputer kit, is added to Claude Code with a single command:

```
/plugin install cwc-makers@claude-plugins-official
```

The text before the `@` is the plugin's name, and the text after it is the marketplace it comes from, `claude-plugins-official`. Once it is installed, the `/maker-setup` command is available for setting up an M5Stack Cardputer-Adv.